**Q: How do we score our agent and keep a bad version from shipping? Someone also mentioned "shadow mode," and I don't know what that is.**

Two components handle this in the production-ready stack described in Anthropic's article "Don't let infrastructure slow down your agent build."

An evaluation harness runs every task through the agent, grades the results and reports a score. It can also gate each release and score the agent in shadow mode, where the agent runs alongside the human process without making real decisions.

An agent release CI/CD pipeline runs newly tagged versions of the agent against regression eval sets before release. It promotes only the agents that pass the thresholds you're comfortable with.